**Overriding or clearing a workspace's rate limits in the Claude API**

When a workspace needs rate-limit overrides put in place, or existing overrides removed, the Claude API handles the change one rate-limit group at a time. The caller fills in the workspace's ID and a rate limit ID in this path and sends a POST request:

```
POST /v1/organizations/workspaces/{workspace_id}/rate_limits/{rate_limit_id}
```

The operation is named Set Workspace Rate Limits. Its companion for reading a workspace's limits is List Workspace Rate Limits, a GET request.